**`TaskCreate`, `TaskGet`, `TaskUpdate`, `TaskList` and `TodoWrite`: no longer default tools**

These five are the todo and task-tracking tools of the Claude Agent SDK for TypeScript. Version 0.3.233 took them out of the default tool surface on Opus 4.8, Sonnet 5, Fable 5, Mythos 5 and newer models. Any of three steps keeps them: name them in the `tools` option, reference them in `allowedTools`, or set `CLAUDE_CODE_ENABLE_TODO_TOOLS=1`.

```ts
allowedTools: ['TaskCreate', 'TaskGet', 'TaskUpdate', 'TaskList', 'TodoWrite']
```